`JSONRPCMessage` is the most general message type in the Model Context Protocol (MCP) schema, version 2026-07-28. It refers to any valid JSON-RPC object that can be decoded off the wire or encoded to be sent. The type is a union of three members: a request that expects a response, a notification that does not expect one, and a response that carries either a result or an error.

```typescript
type JSONRPCMessage = JSONRPCRequest | JSONRPCNotification | JSONRPCResponse;
```